**Sorting finished work from unfinished work**

When a long Claude answer pauses, part of it may be done and part still half-written, and only the finished part belongs in the next request. The Claude API sorts this out in the response. Finished blocks, which the resuming request sends back, sit in `content`. Unfinished items, such as one of type `incomplete_text`, sit in a separate field that is purely informational and must stay out of `messages`. In Resumable Messages (beta), that separate field is named `incomplete_content`.